Planning a walking holiday, a retired postman had Claude search the web for ferry connections between two islands. Claude returned a tidy paragraph with links beneath its claims. He was about to book hotels around that paragraph without opening a single link.

Those links deserve a visit first. When working with web search results, users should review Claude's cited sources, meaning the websites that Claude references for its answer. Claude's reply is a synthesis, a combined account of what it found, and the original websites may contain important context or details that the synthesis does not include. For the postman, that means opening each cited page and reading what it says around the sailings he cares about, then comparing it with Claude's paragraph. He books only once the original pages support his plan.